**Q: Am I right that doc-extract in Claude for Healthcare leaves nothing on disk after it runs?**

Yes. The doc-extract skill in Anthropic's Claude for Healthcare plugin is one script with no state. It reads an input file, prints JSON to stdout, and writes nothing to disk. The skill describes this design as "PHI-safe" (PHI is protected health information) because it uses no caches and no temp files. Caching is left to whoever calls the script: if a calling skill wants to keep extracted text so that it does not process the same document twice, that caller owns the cache, and doc-extract itself stores nothing.